**Design note: judging and correcting a design system's output in Claude**

A design system (in beta on Claude's Pro, Max, Ultra, Team and Enterprise plans) exists so that decks, designs and prototypes start from a company's brand rather than Claude's defaults. A fair test therefore leaves the brand out of the prompt. Once a new design system has saved content, it shows up in its creator's + > Design system menu. Request an ordinary deck with no mention of colors or fonts, and if the result looks like the company, the system works.

When it doesn't, match the fix to the kind of miss.

*The whole result is near the brand but off.* Give Claude more examples of the brand: finished decks, product screenshots, or a sync from your code. After adding them, state exactly what should change.

*A single color or component goes wrong again and again.* Write the rule in that item's usage note. Usage notes tell Claude how to use a color, a type style or a component, and when to avoid it. For example, a note on an accent color might read, "Use for primary buttons only, never for backgrounds." For components, Claude reads the note before it builds with that component.

*The typefaces were swapped for others.* Naming a font on the design system's page isn't enough, because Claude can't use a font that has no file. Upload the font files in the Typography section.